Sana's habit with any error is to close the window and start over. Today the sales manager signed in to claude.ai from the import wizard in Claude Desktop on third-party (3P), fetched her export, clicked **Import**, and got **Import failed** with a code. Her cursor is already heading for the close button.

Here that habit costs something. Closing the wizard deletes an export that was fetched by signing in, and there is a limit on how often an export can be fetched. If the wizard still shows **Import**, Sana should click it again with the wizard left open, which reuses the export she already has. In any other case, such as when the button is gone or the export came from a file, the way to retry is to run the import again from **Settings > Import & export**.